To see what is scheduled for today or this week, how scores are trending and what is slipping, a student using the claude-for-legal law-student plugin runs the study-plan skill with `--status`. To have the weightings adjusted and the next stretch of the daily schedule filled in, the student needs the mode that re-reads the `session_history` log of past sessions, which is `--update`.

```
/law-student:study-plan --status
/law-student:study-plan --update
```